presentation-story-architecture is a skill within the Claude marketplace plugin Presentations & Slides Design - Automations.app. The listing says it builds three things: a coherent slide narrative, a story arc and an action-oriented slide outline. It works from authorized notes, from research or from a brief as its starting material.